Async tools, used without a message thread on the Claude Messages API, add no storage of their own. The feature keeps a slow tool call open through a running result, meaning a `tool_result` block with `status: "running"`, until a final result ends the call. Putting the conversation on a message thread changes the retention picture. A thread isn't eligible for zero data retention (ZDR), and its own retention applies to every part of the conversation, including calls that haven't received a final result.